The source-management skill in Anthropic's Enterprise Search plugin gives Claude a direct test for what is connected: check the available tools. Each MCP source, such as a chat or email system attached through an MCP server, corresponds to a set of MCP tools. If the tool prefix for a given source is available, the skill counts that source as connected and searchable.